**Q: We hit "The block is bound to a different conversation" from the Claude API now and then. I figured it was transient and added retries with backoff. Why doesn't it clear?**

Resending the same request body fails the same way every time. That 400 comes from the preserved-thinking prefix check in `error` mode (`thinking.block_binding.prefix_mismatch_behavior` set to `"error"`, beta header `thinking-binding-controls-2026-08-01`). On models such as Claude Fable 5.2, it means that a replayed thinking block no longer matches the conversation before it.

The request is rejected before any output is produced, so there is no partial response to salvage. The body has to change. The error message names two options: remove the block, or set `prefix_mismatch_behavior` to `"drop_block"`. Either one gives up that block's reasoning, so also find the edit to earlier history that caused the mismatch.